A cron task at a vineyard's order-fulfilment service wakes every few minutes to see what the agent has done. It exits quickly, so holding a live connection open doesn't suit it. The developer has started sketching a loop that tracks page positions manually.

Polling a session's events fits this task, and the Ruby SDK for Claude Managed Agents handles the paging. A session is one run of an agent, and its events record activity such as messages, tool use and status changes. `client.beta.sessions.events.list` takes the session ID, and `auto_paging_each` moves through the pages automatically.

```ruby
client.beta.sessions.events.list(session.id).auto_paging_each do |event|
  puts "#{event.type}: #{event.id}"
end
```

Every event exposes `type` and `id`. The task can remember IDs to skip events that it handled on an earlier run. `event.type` is a Symbol, so a filter compares it with `:"agent.message"`, not with the String `"agent.message"`.